A school district's office manager is moving staff to a new way of booking rooms. Her first draft covered the launch day and nothing before or after it. She wants an outline that covers the whole life of the change.

The change-request skill in Anthropic's Operations plugin tells Claude to build each request with a four-stage change management framework, applied in this order:

1. **Assess**: what is changing, who is affected and how much it matters.
2. **Plan**: communication, training, support and a timeline.
3. **Execute**: announce, train, monitor adoption and address resistance.
4. **Sustain**: measure results, reinforce new behaviors and record lessons.

Her draft touched only the third stage. When she runs `/change-request` with a description of the booking change, the assess-plan-execute-sustain framework brings in the other three.